For work that needs licensed macroeconomic data inside Claude, the Claude plugin marketplace carries an entry that claims access to 290M+ time series. By the listing's account, those series can be discovered, retrieved and analysed straight from an AI workflow. The plugin behind the figure is Macrobond Assist, and its page, which offers an "Add to Claude" link, is claude.com/marketplace/plugins/macrobond-ai-datafeed-mcp.